Deciding from data "instead of a gut feeling" is what lets a humanitarian team adjust to what a community needs. That flexibility and responsiveness matter now more than at any other time, because funding is tight everywhere and the industry is expected to do more with less. The argument belongs to Kristy Crabtree of the International Rescue Committee (IRC), who made it while talking with Anthropic about the Burkina Faso pilot in which the IRC built offline health-data dashboards with Claude.